# The Claude Code sandbox as of version 2.1.325

Claude Code can run Bash commands inside a command sandbox. Version 2.1.325 (November 13, 2026) adjusted four aspects of it: approvals, protected files, credentials and hosted sessions.

## Approvals

Being sandboxed stopped exempting a command from prompts. The release made sandboxed Bash commands go through the ordinary permission flow unless `sandbox.autoAllowBashIfSandboxed: true` is set. Where managed settings enable the sandbox, an administrator who wants prompt-free commands places that setting in the highest-ranking managed source.

## Protected files

In the launch folder, the sandbox already refused sandboxed writes to the settings, skills, agents, commands and hooks under `.claude`. The release extended the refusal to added directories. Git operations can run into this kind of protection, so the same version added a note for Claude whenever a sandboxed `git checkout`, `git stash` or autostash pull cannot update protected files such as those in `.claude`.

## Credentials

The sandbox starts some programs for its own use, its network bridge being one of them. Version 2.1.325 removed Claude Code's sign-in tokens and API keys from the environment of those programs. It also took the passphrase of the mTLS (mutual TLS) client key out of the environment of ripgrep, local git commands and the sandbox runtime's own helper programs.

## Hosted sessions

A hosted container has no command sandbox. For that reason, the release changed Claude Code on the web, cloud scheduled tasks and Cowork cloud sessions so that they start even when `sandbox.failIfUnavailable` is set.